**Summarizing once a Go tool run passes 100,000 input tokens**

A long tool run in the Anthropic Go SDK can be summarized when its input grows past a size such as 100,000 tokens. Iterate with `All()`, compare each message's `Usage.InputTokens` with the limit, and schedule a compaction when it is exceeded. The compaction response also arrives through the loop, but scheduling has no effect while that message is being handled, so no guard against a double compaction is needed. The scheduling method is `CompactBeforeNextTurn()`, available with beta `compact-2026-09-04`, which you pass in `Betas`.

```go
// inside: for message, err := range runner.All(ctx)
if message.Usage.InputTokens > 100_000 {
	runner.CompactBeforeNextTurn(anthropic.BetaCompactionConfigUnionParam{})
}
```